A setup checklist for Claude Platform on AWS in Ruby has three items. First, install the main `anthropic` gem, which is the Anthropic Ruby SDK. Second, add `aws-sdk-core`, which this integration requires. Third, identify the workspace, either by setting `ANTHROPIC_AWS_WORKSPACE_ID` in the environment or by giving `workspace_id:` to the constructor. The class that these steps prepare is `Anthropic::AWSClient`, and it is available in beta.

```bash
bundle add anthropic
bundle add aws-sdk-core
```